Counting who is locked out tells an admin where to look after finding a Google Workspace SSO/SCIM email mismatch in a Claude Enterprise plan or a Console organization using SCIM provisioning. One or two affected people suggest something particular to their accounts, so their profiles are the place to inspect. A mismatch in the same email format across most or all provisioned people points instead to the identity provider's SCIM attribute mapping, where the correction belongs. That wider case is a systemic attribute mapping problem.